**Tools named for reports, dimension items and lists**

Running a report and searching dimension items each have a tool named after the action, `run_Report` and `search_Dimension_Items`. Three further tools share the prefix `list_`: they are `list_Component_Usage`, `list_FrequentlyUsedWith` and `list_SimilarTo`. Together these five account for part of the 24 tools that the Claude marketplace shows for the Adobe Customer Journey Analytics plugin.